Command-line errors are one category of Claude Code runtime errors, and they have four origins. The first is the `claude` command line together with its subcommands. The second is a command name that you submit at the prompt. The third is commands such as `/security-review`, which gather context by running shell commands before their prompt runs. The fourth is `/tui`, which belongs to the group because it relaunches the CLI.